# How to review a branch or pull request with Claude Code 2.1.329 and 2.1.330

**Review the whole branch.** Run the command with no target:

```
/code-review
```

Claude Code 2.1.329 (November 19, 2026) changed this form, on most models, to review the whole branch against the default branch. That release also fixed the command losing the diff on multi-commit branches.

**Review a pull request.** Give the command a pull request URL, or use a number with `--fix`:

```
/code-review <pr number> --fix
```

As of 2.1.329, both of these forms stop without reviewing when `gh pr diff` is refused or fails. If the command halts, find out why `gh pr diff` did not succeed before trying again.

**Read the cost confirmation before an `/ultrareview`.** On Team and Enterprise plans, version 2.1.330 (November 20, 2026) improved that confirmation. When the remainder of your monthly spend limit is less than a review usually costs, the confirmation says how much is left.

**Expect a possible pause when discarding changes in auto mode.** Auto mode is one of Claude Code's permission modes. Version 2.1.329 made it run `git status` less often, so most requests wait less in large repositories. The trade-off concerns git commands that discard changes, such as one issued to throw away unwanted fixes after a review: such a command may be blocked until the working tree has been checked.